**Q: I'm browsing Anthropic's terraform-provider-anthropic repo on GitHub and heard the coding agent example ships with a pull request checklist. Is it just a "make sure the tests pass" reminder?**

It covers more than that. The Claude Managed Agents `coding-agent` example in terraform-provider-anthropic includes a sample pull request (PR) checklist at `examples/managed-agents/coding-agent/backend-conventions/CHECKLIST.md`, and it has three items:

```markdown
# PR checklist
1. `pnpm lint && pnpm test` is green locally.
2. New behaviour has a test that fails without the change.
3. The PR description says why, not just what.
```

The first item asks for both linting and tests to pass locally. The second requires new behaviour to come with a test that would fail if the change were absent. The third concerns the write-up, which should give the reason for the change as well as describing it.